December 1, 2026 is the date on which Claude Team plan organizations get Unified Claude switched on by default, unless an admin acts first. To stop the automatic change, an admin must select "Keep disabled" before then. The default applies to the setting named "Chat and Cowork unified," which merges chat and Claude Cowork into one conversation and sits in Organization settings > Capabilities.